**New to the Anthropic Rust SDK. Where do organization webhooks live, and what can I do with them?**

Organization webhook endpoints are handled by `client.beta().organization().webhooks()`, part of the SDK's beta namespace. Every request it makes goes to a path under `/v1/organizations/webhooks`.

Six methods are available. Five cover the life of an endpoint: `create` makes one, `retrieve` fetches one, `update` changes one, `list` returns them as a page, and `delete` removes one. The sixth, `regenerate_signing_secret`, regenerates an endpoint's signing secret. Each method takes its own params type, for example `WebhookCreateParams` for `create` and `WebhookRegenerateSigningSecretParams` for `regenerate_signing_secret`.